**Decision guide: answer, partly answer or skip the strategic block in /demand-intake**

Counsel using the `/demand-intake` skill from the litigation-legal plugin of Anthropic's claude-for-legal repository face a choice once a demand triggers the strategic block, the questions on leverage, tone, privilege and related risks that follow the core intake.

**Answer now.** This takes roughly 5-7 minutes and covers every strategic question. The skill has Claude say that this block is where most of the pre-writing value lives.

**Answer partial.** This suits a user who is ready for some questions but not all; only that subset is walked.

**Skip.** Drafting proceeds from the core block only, and Claude is to caution that the draft will be thinner. The intake file records the choice:

```yaml
strategic_block: skipped        # answered | partial | skipped
skipped_reason: string | null   # captured if user provided one
```

The reason field stays null unless the user offered an explanation.

**What a skip does downstream.** The demand-draft skill, which writes the letter, honors the decision, but its pre-draft gate runs regardless. Sections that rely on strategic answers carry the marker `[SME VERIFY: leverage/tone/privilege not captured in intake]`. The `/demand-draft` command also asks once more whether the user would like to finish the strategic block before drafting begins.

**One thing a skip leaves uncaptured.** Question 13, privilege filters, lists the internal analysis that must stay out of the letter: facts not yet verified, doubts about the sender's own case, strategic reasoning and prior settlement discussions. The skill's warning is that one badly worded sentence can waive privilege on related analysis, and it asks the user to be explicit about what is excluded.